How much information can fit in one line of a task list? A UI designer asking this finds a worked answer in the Canopy build plan, the specification for a JIRA-like app kept at `prompts/canopy/BUILD_PLAN.md` in Anthropic's archived repository anthropics/riv2025-long-horizon-coding-agent-demo.

Each issue row in Canopy's backlog view is at least 40px high. It carries a checkbox for bulk selection, an issue type icon colored by type, and a clickable issue key such as "CAN-123" that opens the detail. The summary is truncated with an ellipsis. A story points badge appears if points are set, and a colored arrow icon shows priority. Labels are colored pills, with at most 2 visible plus "+N more". The assignee avatar is 24px, a due date (if set) is colored when overdue, and a six-dot drag handle appears on hover.